# Decision guide: why did `claude plugin eval` exit 1?

A team that gates CI on `claude plugin eval` (Claude Code v2.1.269 or later) needs to tell a low score from a broken run. Ask these questions in order.

**Did the command refuse the target?** If the output says "cannot be evaluated where sessions load it", you passed the name of a plugin from a marketplace added from a local path, and no session could currently load it from there. Exit code 1 comes from that refusal. The sentence after `no session could load it now.` gives the reason, for example a catalog that could not be read or that has dropped the plugin. Use `claude plugin marketplace list` and restore the directory or the catalog entry. If only the plugin's source matters, target the directory, as in `claude plugin eval ./plugins/formatter`.

**Did any case score below the threshold?** `--threshold` defaults to 1.0, so a single imperfect case produces exit 1 even when the results look good. Set the flag to the score that you actually require:

```bash
claude plugin eval . --threshold 0.8
```

**Were runs refused Bash despite a grant such as `--allow-tools Bash Write`?** Ignore the shortened per-run progress line and read the full error in the summary's `NOTES` column, or in the run's `error` field under `--json`. A named managed setting indicates shell grants refused on a managed machine. Otherwise the issue is that shell grants need a sandbox.

**Did every case reach the threshold?** Then look at stderr. A line there names the cause, and it is printed under `--json` too. Examples are a case file that failed to load and runs that ended on an API error.